Model training has finished overnight, and a PhD candidate in cardiology now wants to group her cells, view them on a plot and learn which genes differ among the groups. The last two steps of the example workflow in the scvi-tools skill of Anthropic's Bio-Research plugin cover this.

Clustering and visualization come first. The `cluster_embed.py` script computes neighbors, UMAP and Leiden clusters from the trained data, with the resolution set to 0.8 in the example:

```bash
python scripts/cluster_embed.py results/adata_trained.h5ad results/ --resolution 0.8
```

Differential expression follows. This command takes the model, the clustered data and an output file, and `--groupby leiden` groups the cells by Leiden cluster:

```bash
python scripts/differential_expression.py results/model results/adata_clustered.h5ad results/de.csv --groupby leiden
```

Because the second command reads `results/adata_clustered.h5ad` and groups by the clusters, she runs the two in this order and finds the outcome in `results/de.csv`.